In the Python SDK's Claude Admin API list calls, `limit` sets the page size and not the total. This holds for the lists of organization members, invites, workspace members and API keys. A `for` loop over the result requests more pages as it needs them, so `limit=10` on a workspace with 25 members still prints 25 lines.

```python
client = anthropic.Anthropic()

members = client.organization.workspaces.members.list(
    "wrkspc_01JwQvzr7rXLA5AGx3HKfFUJ", limit=10
)

for member in members:
    print(f"{member.user_id}: {member.workspace_role}")
```